**A thinking block is a thinking block. Why does it matter which Claude model my capture came from?**

Blocks differ in what they carry. On a model with preserved thinking (Claude Fable 5.2, Claude Mythos 5.2, Claude Fable 5.1, Claude Mythos 5.1, Opus 5.5+, Sonnet 5.5+, Claude Haiku 5.5), a block's `signature` records the conversation that produced it, and the Claude API verifies that record on replay. A block minted by a model without preserved thinking has no such record, so replaying that capture can never show a prefix break, however much your harness rewrites history. Capture the test slice on the model you are targeting. `drop_block_probe.py`, the replay script, prints the capture's model ids, and you should check them.